**Q: Can a change to the Anthropic Terraform provider be breaking without touching any resource schema, say a release or dependency change?**

It can. The provider's REVIEW.md has a class of breaking change called "requirements rise", and it covers four things:

- the minimum Terraform version or plugin protocol (`terraform-registry-manifest.json`),
- the registry address,
- the platforms in the release build,
- a dependency bump that changes behaviour on the wire.

The last item carries a condition: what counts is a bump that changes behaviour on the wire. REVIEW.md tells reviewers to report a break in this class like any other, as a blocking finding at the highest severity.